`results = [browser.tool_result(c) for c in calls]` looked tidy to the author of a Python tool that updates menu prices on food-delivery dashboards. The comprehension runs every browser action Claude requested, even after one has gone wrong.

The browser use tool requires execution to stop at the first failed call in a turn, so a hand-written loop over the Python SDK's beta browser toolset tracks failure with a flag:

```python
NOT_EXECUTED = "Not executed: an earlier action in this turn failed."

results = []
failed = False
for call in calls:
    if failed:
        results.append({
            "type": "tool_result",
            "tool_use_id": call.id,
            "toolset_name": call.toolset_name,
            "content": NOT_EXECUTED,
            "is_error": True,
        })
        continue
    result = browser.tool_result(call)
    failed = bool(result.get("is_error"))
    results.append(result)
```

`browser` is the driver, a subclass of `BetaAbstractBrowserToolset20260801`, and `calls` holds this turn's `tool_use` blocks for it. The flag begins as `False` for each turn, is set from each executed result's `is_error`, and routes all later calls to the "not executed" answer.